**Q: Inside my `for` loop over Claude's tool runner, am I supposed to spot the tool call and send the result back, like in a hand-written loop?**

The runner does that part. The Claude SDK tool runner (beta) is an iterable, and what it yields is messages from Claude. On every iteration it checks whether Claude requested a tool use. When Claude did, the runner executes the tool, sends the result back automatically, and yields Claude's next message. Your loop body can simply read what arrives, as in this Java example with a runner already created:

```java
for (BetaMessage message : runner) {
    IO.println(message);
}
```

Ask about the weather in Paris, and if Claude calls your weather tool, the runner runs it and hands you Claude's following message.